Purple gradients and Inter headings are banned by the creative director of a board-game publisher, and the developer who generates each game's launch page needs that ban in a few lines of prompt.

For Claude Opus 4.8, which produces distinctive front ends with minimal guidance, this compact snippet works well:

```text
<frontend_aesthetics>
NEVER use generic AI-generated aesthetics like overused font families (Inter, Roboto, Arial, system fonts), cliched color schemes (particularly purple gradients on white or dark backgrounds), predictable layouts and component patterns, and cookie-cutter design that lacks context-specific character. Use unique fonts, cohesive colors and themes, and animations for effects and micro-interactions.
</frontend_aesthetics>
```

It lists what to avoid and then what to use. The snippet pairs with the two approaches that move Claude Opus 4.8 off its default cream-and-serif style: giving a concrete design spec, or asking the model to propose visual directions before building. The developer adds one of those so that each game's page gets its own look.